**Q: If I add a shared budget to a group, will members see a balance or the group's name in Claude? I want to know what to tell them.**

They won't see either. With a pooled group budget (a group's shared monthly amount, in beta on Claude Enterprise plans), users never see the group's name or the pooled budget amount.

Nothing changes for them until they reach their own monthly spend limit or every pooled budget they can use is used up. At that point, a message appears in the message box with a "Request more" button. If the pool is used up, the message says their team's shared budget has run out. Requests that users send appear under Review requests.